Recall, in the context of SWE-bench Pro, means a model reproducing parts of the public benchmark's tasks from training. A model judge found strong signs of it on some problems, so Anthropic recounted its Claude cost and score comparisons without them. Each comparison kept its direction and each tie remained a tie. Score gaps shifted by less than 2 points, and no cost ratio moved by more than 11% of its value. An effect of recall is still possible, since models might have seen the unflagged problems as well.